Most of Hana's tasks are tricky concurrency fixes, but today she needs a batch of typos corrected in a README. Her habit has been to change the default model in settings, send the small job, and change it back afterward.

Projects in Claude Code makes that round trip unnecessary. In a project (public beta on Pro, Max, Ultra, Team, and Enterprise plans), each task runs as a thread, and the **Threads** setting in **Project settings > General** supplies the model for new threads. To use a different model for a single task, Hana asks for it in the task itself:

```text
Fix the typos in the README. Do this task with a smaller model.
```

If she only thinks of it after the thread has started, she opens the running thread and uses its model picker instead.